**Security review question: does our IP allowlist count as a sandbox control for agents?**

**Answer:** Don't record it as one. IP allowlisting (beta) checks the requests you send to covered endpoints; it does not govern the agents in Claude Managed Agents. A session in a cloud environment has no address you could add, and that holds even when a scheduled deployment launched it.

Containment needs its own settings. Limit the agent's network through the environment's `networking.type`, set to `limited` with only the hosts the agent needs. Keep Claude API keys and Claude API access tokens out of the agent's reach altogether, including through a vault, because the allowlist cannot be relied on to contain an agent holding either.